# Changes that are easy to miss in self-hosted Claude Managed Agents upgrades

Many incompatibilities in self-hosted Claude Managed Agents 0.20.0 show up as a failed startup or a `400` response. Others alter behavior while things appear to work, so operators have to look for them deliberately.

Event streams, the connections that deliver a session's events to a client, have two quiet closing conditions. In releases after 0.16.0, ten minutes with no event ends the stream, though the turn might still be in progress. In releases after 0.17.0, the stream also ends 1 minute past the expiry of a single sign-on token, while the turn carries on. Neither case gives the client an error. Recovery is to reconnect, using a fresh token in the expiry case, and list past events. Raising `limits.event_stream_idle_timeout` is a stopgap for idle closures until clients reconnect on their own.

Permissions can shift too. After 0.16.0, the numbers for a memory store's `access` are swapped, so a numeric value silently yields the other permission. Sending `read_only` or `read_write` avoids this.

Access rules deserve a review when upgrading from 0.17.0 or earlier. Agent tokens carry new claims, and a verifying service with an outdated deny rule on `sub` lets tokens pass. An issuer shared with other organizations, such as Google or GitHub Actions, needs limits on who gets a role. Otherwise strangers might sign in, or the server might not start.

Speed is the last case. From 0.16.0 or earlier, agents using fast mode with Claude Opus 4.8, or with any model on Amazon Bedrock, Microsoft Foundry, or a `bedrock-invoke` model gateway, must meet the fast mode requirements. Existing agents that don't fall to standard speed without an error, and saving one or overriding a session's model with fast mode is refused.